**Q: Do I need to write my own backoff for the Anthropic TypeScript SDK? I remember it not retrying 408s.**

That memory goes back to before October 2023. Version 0.6.5 of the Anthropic TypeScript SDK (`anthropic-sdk-typescript`), released on 2023-10-11, added retries on 408 Request Timeout and handling of a `retry-after` value given as a date. Version 0.8.0 (2023-10-24) changed the client's retry behavior to exponential backoff, in which the wait grows with each attempt.

About a year later, version 0.28.0 (2024-10-04) began sending a retry count header and allowed you to override that header. Client-side exponential backoff has thus been part of the SDK's history since 0.8.0.